A developer of a school timetable tool is linking Claude to his private scheduling server. Reading the container setup, he is puzzled that one container forwards to `localhost` when the proxy lives in a different container.

This is intended in the local Docker Compose quickstart for MCP tunnels on Claude Platform (research preview), where the tunnel stack consists of the proxy and `cloudflared`. The entry under `services` reads:

```yaml
  cloudflared:
    image: cloudflare/cloudflared@sha256:0e56c13c7058fcef9c4f0e7d83372f82330548dbf8f8b366f3d8b506526d93b2
    command: tunnel --no-autoupdate run --url http://localhost:8080
    environment:
      - TUNNEL_TOKEN
    network_mode: "service:mcp-proxy"
    restart: unless-stopped
```

The line `network_mode: "service:mcp-proxy"` makes `cloudflared` share the proxy's network, so `http://localhost:8080` reaches the proxy, which is configured to listen on `:8080`. The image is pinned by digest. `TUNNEL_TOKEN` comes from his shell environment, so he exports the token copied from the Claude Console before starting the stack.